Sofia, a QA lead, knows that a nightly test report lands right at 9:00. She asked Claude Code to read it once at 9am, and Claude looked about a minute too soon and found nothing.

Her request became a one-shot session-scoped task, a prompt that fires a single time inside the session. Claude Code can run a one-shot task scheduled for `:00` or `:30` up to 90 seconds early, which keeps many sessions from calling the API at the same moment.

When the timing matters, choose any other minute. Sofia can phrase it in natural language:

```text
at 9:03am, read the nightly test report
```

In cron form, three minutes past nine is `3 9 * * *`. The early start concerns only tasks set on the hour or the half hour.